**Switching modes in Claude Code on Windows, July 2025**

On a Windows machine whose Node.js version supported terminal VT mode, shift+tab began switching modes in Claude Code on July 23, 2025, with release 1.0.56. Four days before that, release 1.0.54 had made alt + m the Windows shortcut for the same action. These shortcuts followed a larger change from July 11, 2025: provided Git for Windows was installed, Claude Code 1.0.51 could run with native Windows support.